**Q: If a check keeps failing in "Ship Your First Managed Agent", I figured Claude Code can just peek at the solutions folder or adjust check.py. Can it?**

Neither is allowed. The CLAUDE.md for this Claude Managed Agents workshop forbids opening `solutions/`, which is the answer key. Claude Code is told to work from the stub comments in `agent.py` (the notes on its unimplemented functions) and from the installed `anthropic` package.

`check.py` is off limits for editing too. It is one of four files declared fixed, along with `provided.py`, `state.py` and `cleanup.py`. The only file Claude Code normally edits is `agent.py`. The exception is the set of optional prompt, memory-seed and skill files, such as `prompts/commander.md`, `memory-seed/*.md` and `skills/postmortem-report/SKILL.md`, which it changes when the participant asks.